**Your own OAuth client**, named **Use your own OAuth client** in other forms of Claude's **Add custom connector** dialog, is an option under **OAuth client**, the setting for how Claude identifies itself to the server's authorization server. You supply a client ID that you registered with the remote MCP server. The dialog also takes a secret, which stays blank unless your authorization server requires one.